Before posting a schedule change to every member, a climbing gym's assistant stops and waits for a go-ahead. The front-desk manager types an unrelated question into the chat instead, and the developer wonders what the backend may send at that moment.

In Claude Managed Agents, a session (a stateful interaction with an agent) with `stop_reason: requires_action` is waiting on the client. It then accepts only settle events, meaning events that resolve work already in progress rather than starting new work: `user.tool_confirmation`, `user.tool_result`, `user.custom_tool_result` and `user.interrupt`.

For the gym, the backend first sends the manager's decision as a `user.tool_confirmation`, or sends `user.interrupt`, and submits the new question afterwards. There is one qualification: with async tools, a session waiting on the client usually accepts a `user.message` as well. That is "usually," not always, so the backend should not depend on it.